**Recovering when a threaded conversation is gone**

An agent loop on the Claude Messages API can use message threads (beta header `message-threads-2026-08-12`) to send only new messages each turn while the server holds the rest. Storage is best-effort, so the application should keep the whole history itself. If a continue request comes back as HTTP 404, the application resends every message in a fresh request with `"thread": {"type": "create"}`, a step called a replay. The error code that calls for this replay is `thread_not_found`.